A marketing writer preparing a white paper needs to find analyst reports on his topic and read them in full. He wonders which parts of Claude's connection to IDC research deal with finding and fetching documents. The IDC Quanta connector, listed in the Claude marketplace, links Claude to IDC's research library, and five of its 24 tools (the named operations it exposes) concern search and documents:

```
search_get_full_document
search_lookup_entities
search_search_data_products
search_search_documents
document-download_search_download_document
```

Four carry the `search` prefix, and their names refer to getting a full document, looking up entities, searching data products and searching documents. The fifth is the only tool under the `document-download` prefix. The writer puts his question to Claude in plain language. IDC Quanta retrieves only IDC content he is entitled to, so his entitlement sets what he can reach.